Mei's worker program runs tools for a Managed Agents session (beta, Claude API) on a `self_hosted` environment. It waits for the session to pause, then looks up what to run. After `async_tools` was enabled on the session, the worker sometimes waits forever.

Each `user.tool_result` event that the client sends needs a `tool_use_id`, the id of the matching `agent.tool_use` event. That id can be found in `stop_reason.event_ids` on the last `session.status_idle` event, which is what Mei's worker reads. With `async_tools` enabled, however, the session may never enter the idle state. The client should watch for `agent.tool_use` events and not session status:

```
GET /v1/sessions/{session_id}/events?types[]=agent.tool_use
```

Mei uses each event's id as the `tool_use_id`, and she runs a call only if its `evaluated_permission` is `allow` or a `user.tool_confirmation` has allowed it.